Theory/Computation is the third pillar of scientific work listed in the Intuition Pumps reference, a file in the scientific-problem-selection skill of Anthropic's Bio-Research plugin. Its Logic dimension means using computational tools to make discoveries, and the example given is applying AlphaFold to identify protein functions. Its Technology dimension means building new algorithms or models, such as developing machine learning architectures for biological data.